Two kinds of ID come up when managing Claude Tag (beta, Claude Enterprise only) with the Anthropic Terraform provider: those that Slack assigns and those that Claude Tag assigns. A workspace is addressed by its Claude Tag ID, prefixed `slws_`, which goes in `id` on `anthropic_beta_claude_tag_slack_workspace`. For a channel, you supply the workspace ID and channel ID from Slack itself, and they go in `slack` on `anthropic_beta_claude_tag_slack_channel`.